# Questions and answers: who decided a Connector Request, and when?

A Connector Request gathers members' requests for one directory connector. It belongs to the Claude Admin API's beta Connectors API, offered to Claude Enterprise organizations but not to Claude Console organizations or those with HIPAA readiness enabled.

**What does a successful Approve Connector Request call record?** The caller, an Admin API key with the `write:connector_requests` scope, becomes `resolved_by` for every member who was waiting, and one new `resolution_id` covers them all. The call also removes any Connector Request Block and returns the enabled Connector's ID as `connector_id`.

**How do I tell a key's decision from a person's?** Read `resolved_by.type`. The value `api_actor` comes with an `api_key_id` prefixed `apikey_`, and it stays visible after the key is deleted. The value `user_actor` identifies an owner who acted in claude.ai, through `user_id`, `name` and `email_address`.

**Why is `resolved_by` null?** The status may still be `pending`. Otherwise the deciding owner has left the organization or deleted their account, or Anthropic enabled the connector.

**How do I see which requesters one decision answered?** Compare `resolution_id` values, which are prefixed `rsln_`. Everyone answered by the same decision has the same value. Expect null while `pending` and for decisions made before decisions had identifiers.

**Which timestamp means what?** All three are RFC 3339 strings. `resolved_at` gives the time of the decision that `status` reports and is null while `pending`. `created_at` gives when the earliest of the current requesters asked. `latest_requested_at` gives when a member last asked.